While writing the sandbox configuration for a newsroom's fact-gathering agent, a developer wonders how the isolated pods will get through to the company's own agent servers, given that network policy fences them in.

Self-hosted Claude Managed Agents on Kubernetes handles this with `egress.cmaServer` in `cma-values.yaml`, the values file of the sandboxes chart. This setting opens the path to your servers. It identifies the server pods by namespace and label, and gives the port they listen on:

```yaml
egress:
  cmaServer:
    pods:
      namespace: cma-server
      matchLabels:
        anthropic.com/role: server
    port: 8400
```

The server chart runs its two servers in the namespace `cma-server`, while sandboxes live in `cma`, so the path crosses namespaces. The label to match is `anthropic.com/role: server`, and the port is 8400. The block sits beside `egress.mode`, and it appears in this same form in both a `publicInternet` and a `closed` configuration.